The `cold-start-interview` skill belongs to the commercial-legal (Commercial Counsel) plugin in Anthropic's claude-for-legal repository. Once it has written the practice profile, the file that records how a contracts team works, it tells Claude to offer "Want to see what I can help with?" If the user says yes, Claude is to show a specific list tailored to commercial contracts rather than a generic template. The skill says this one offer solves both the cold-start problem and the value-prop problem. Claude skips the step when the user already named a concrete first task during the interview.